**data-consolidate: Step 2, Freshness check**

Step 2 of the data-consolidate skill in Claude for Manufacturing is the freshness check. The skill records every source's last refresh timestamp and the window of dates it covers, and shows these to the user before any joining or any figure. Sources whose windows do not overlap meaningfully are not joined, and the refusal is stated plainly, because joining them would produce a dataset full of manufactured mismatches. The skill treats a stale export as "the normal failure here, not the exotic one."